The `cold-start-interview` skill in the litigation-legal plugin, from Anthropic's anthropics/claude-for-legal repository, asks which side the user mostly represents: plaintiff (asserting claims), defense (responding to claims), both, or varies by matter. It asks because four things differ by side: risk calibration, demand-letter posture, discovery stance and chronology framing. The answer is kept as a default in the practice profile, the CLAUDE.md file the interview writes, which spares downstream skills from asking every time.